The employment-legal cold-start-interview skill, in the anthropics/claude-for-legal repository, tells Claude to build a fresh professional profile from two inputs only: the user's typed answers and the documents the user explicitly uploads. Claude is told not to read personal Claude history, other conversations, `~/CLAUDE.md`, personal notes or any ambient context to fill in practice details. If something relevant, such as a company name, is already visible in the conversation, Claude is to raise it as a question before using it: "I think you mentioned X earlier — should I use that?"